**My dispatcher compares tool arguments with strict equality, and it worked on Claude Haiku 3.5. What response-handling changes should I plan for Claude Haiku 5.5?**

Start with that comparison. When migrating from Claude Haiku 3.5 or earlier (including Claude Haiku 3) to Claude Haiku 5.5, code that matches tool call string parameters exactly must allow for trailing newlines. A check for `"open"`, for example, should also accept `"open\n"`.

Next, handle two more values of `stop_reason` in Messages API responses: `refusal` and `model_context_window_exceeded`. The first matters because Claude Haiku 5.5 runs safety classifiers that can decline a request and has no server-side fallback. Finally, review your prompts. These steps come in addition to the changes that apply to every starting model, such as the new model ID.